**I'm writing a parser. What comes back when I retrieve a skill version from the Claude API?**

The Get Skill Version endpoint, `GET /v1/skills/{skill_id}/versions/{version}`, returns a `SkillVersion` object. An example 200 response has six fields: `id`, `created_at`, `description`, `name`, `skill_id` and `type`. The `created_at` value is a timestamp string, `skill_id` holds the skill's identifier, and `type` is set to "skill_version".

```json
{
  "id": "id",
  "created_at": "2024-10-30T23:58:27.427722Z",
  "description": "description",
  "name": "name",
  "skill_id": "skill_01JAbcdefghijklmnopqrstuvw",
  "type": "skill_version"
}
```

Avoid hard-coding the shape of the `skill_id` value in your parser, because the format and length of skill IDs may change over time.